The owner of a bike repair shop has approved his designs and wants to read every word before anything goes out. His calendar mixes social posts with two customer emails.

Stage 4, copy drafting, of the canva-creator skill in Anthropic's small-business plugin covers both. Each social row (Instagram, Facebook, X, LinkedIn) gets a caption, shown inline below that row. Each email row gets a full email, also shown inline below its row, in this form:

```
Subject: <subject line>
Preheader: <preheader text>

<body text>
```

Checkpoint 3 follows, where Claude asks: "Any captions or emails to rewrite? Flag the date and what to change." He names a date and the change he wants, Claude revises, and the loop repeats until he approves the copy.